`content=` is the argument for raw payloads on the `get`, `post`, `put`, `patch` and `delete` methods of the client in the `anthropic` Python SDK 1.x. It also takes iterators, which serve streaming uploads. Raw `bytes` used to work in `body=`, but 1.x always JSON-serialises that argument, so such calls have to switch.

```python
# 0.x
client.post("/v1/example", body=b"raw payload", cast_to=httpx.Response)

# 1.x
client.post("/v1/example", content=b"raw payload", cast_to=httpx2.Response)
```